# When each part of a Claude Code skill enters context

A Claude Code skill is a directory containing a required `SKILL.md` file and, optionally, supporting files. Its parts reach Claude's context at different moments.

The description comes first. In a regular session, skill descriptions are loaded so that Claude knows which skills are available. This holds for a skill with default settings and for one with `user-invocable: false` in its frontmatter, which only Claude can invoke. The exception is a skill marked `disable-model-invocation: true`, which Claude can't invoke on its own; its description stays out of context.

The full content of `SKILL.md` arrives on invocation, whichever of those three settings applies. Subagents with preloaded skills follow a different rule: they receive the full skill content injected at startup.

Once you or Claude invoke a skill, the rendered content becomes a single message in the conversation and remains there on later turns. Claude Code doesn't read the skill file again on those turns, so guidance that should hold for a whole task needs the form of a standing instruction and not a one-time step. The persistence covers instructions only. It doesn't extend to the skill's `allowed-tools` grant, the frontmatter field that pre-approves tools.

Supporting files come last. A file such as `reference.md` with detailed API docs or `examples.md` with usage examples loads only when needed, so `SKILL.md` can stay an overview with navigation while large specifications wait outside context. A utility script such as `scripts/helper.py` is executed and not loaded.